**Why did my token counts jump after moving from Claude Haiku 4.5 to Claude Haiku 5.5?**

*Nothing in my prompts changed, honestly, not one word. Yet the same documents now register as noticeably more tokens. Did I break something?*

Nothing is broken. The two models use different tokenizers, the component that splits text into tokens. Claude Haiku 5.5 uses the newer tokenizer that arrived with Claude Opus 4.7 and is shared by Claude 4.7 and later models. With it, identical text comes to approximately 30 percent more tokens than it did on Claude Haiku 4.5.

For example, a document that measured 10,000 tokens on Claude Haiku 4.5 would come to about 13,000 tokens on Claude Haiku 5.5. Recompute any token estimates you carried over from the older model.